Anthropic's article "Building AI agents for financial services" says that implementing AI agents in banks and financial institutions is more complex than a typical enterprise deployment. It points to three factors in combination: complex financial contexts, regulatory requirements and direct impact on customer outcomes. Together they create an implementation environment where, in the article's phrase, "thoroughness trumps speed".